**Q: Which scopes do the Zoom `/qm/` endpoints need?**

Look them up for each operation you plan to call. The Zoom plugin's Quality Management reference, quality-management.md in Anthropic's knowledge-work-plugins repository, does not list scopes in its endpoint tables. It notes that scope names for the Zoom Quality Management API are defined per operation and frequently use granular scope names, and it says to check the Zoom API Hub operation page for the exact scopes before implementation. For example, an app that calls both `GET /qm/interactions` and `POST /qm/interactions` should check the API Hub page for each of those two operations.